List Federation Rule Workspaces is an endpoint in the beta organization section of the Claude API. Given the ID of one federation rule, it reports the workspaces in which that rule has been enabled. The request is an HTTP GET with the rule's ID placed in the path:

```
GET /v1/organizations/federation_rules/{federation_rule_id}/workspaces
```

Callers authenticate with an OAuth access token carrying the `org:admin` scope, since Admin API keys are not accepted. The list covers explicit per-workspace enablements only.